**Questions and answers: purged secrets, stored transcripts and beta status in Managed Agents vaults**

A vault in Claude Managed Agents stores an end user's credentials for third-party services so that sessions can reference them by ID.

**Archiving a vault purges its secrets. Does that amount to zero data retention?**
No. `POST /v1/vaults/{id}/archive` purges the secrets of all credentials in the vault and keeps the records for auditing. Zero data retention (ZDR) is a separate data handling status, and vaults and Managed Agents are not eligible for it, except for self-hosted Managed Agents under Legacy ZDR.

**How long does a session transcript last?**
It persists until you delete it, because a session is a stateful resource.

**Is it only vaults that lack HIPAA eligibility?**
Vaults are not eligible, and the ineligibility extends to all Managed Agents sub-features.

**Which endpoints carry these statuses?**
The data handling status applies to `/v1/agents`, `/v1/sessions` and `/v1/environments`. They are ineligible for HIPAA and ineligible for ZDR, apart from the self-hosted Legacy ZDR exception.

**Is there a model on which vaults are out of beta?**
There is none. The Managed Agents API has beta status for all models, and vaults, as part of that API, are in beta on every model.

**What does beta status require in practice?**
Requests that use vaults must carry the beta header `managed-agents-2026-04-01`. A beta header opens access to experimental features and new model capabilities ahead of their arrival in the standard API.